**Should my dashboard raise an alert on rows with blank labels?**

*A few rows lack a project or a tag value, and I planned to flag them as data errors.*

Skip the alert, because such rows are expected in the Usage and Cost Analytics API's beta reports by project and project tag (beta header `analytics-usage-cost-2026-08-24`). They come in two kinds, and a report grouped by both project and project tag shows them apart:

- Rows with no project ID, which have no tag value either.
- Rows with a project ID but no tag value.

One exception changes the diagnosis. If your report includes chat and session tags, a `null` value in `tags.claude_apps` is a separate troubleshooting case, so investigate that case instead.